After an agent closed dozens of tickets by mistake, Fatima, a site reliability engineer, tried to reconstruct what each tool call on her Model Context Protocol (MCP) server had done and who had allowed it. Her only evidence was a plain text log that anyone on the team could have edited.

Auditability and observability are in scope for the MCP Security Interest Group. The group works on requirements for tamper-evident records, meaning records that reveal later alteration, of what a tool call did and under what authority, for compliance and incident review. Auditability is also one of the layers in the group's shared threat model. Fatima can explain in the `#security-ig` channel on the MCP Contributors Discord what her incident review was missing, so that the requirements reflect real cases. Anyone can join that channel.